**Q: Our organization is on zero data retention. Can we pick whichever Claude model we like as the advisor, say Claude Opus 5.6?**

Not automatically. The advisor tool, a beta feature where an executor model consults a stronger advisor model, is eligible for zero data retention (ZDR), but restrictions apply to Covered Models. Covered Models such as Claude Opus 5.6 require 30-day data retention unless your organization qualifies to use them with ZDR, and that requirement holds when the Covered Model acts as the advisor. If your organization or workspace doesn't meet it, the request fails. Claude Opus 5.5 is the alternative in that case: it isn't a Covered Model, and it can advise the same executors as Claude Opus 5.6.